The model, the system prompt and the tools of a Claude Managed Agents (beta) agent are given in the request that creates the agent. In C# they go in `Model`, `System` and `Tools`, with `Name` as the label. `toolset` below is a `BetaManagedAgentsAgentToolset20260401Params` built beforehand. Run this in setup and store `agent.ID`, since agents persist. The method is `client.Beta.Agents.Create`.

```csharp
var agent = await client.Beta.Agents.Create(new()
{
    Name = "Test Writer",
    Model = new BetaManagedAgentsModelConfigParams { ID = "claude-opus-5-6" },
    System = "You write unit tests.",
    Tools = [toolset],
});
Console.WriteLine(agent.ID);
```